**Review comments on a draft summary of MCP Registry spam prevention**

A colleague drafted three sentences about how the MCP Registry, the official metadata repository for publicly accessible Model Context Protocol (MCP) servers, keeps spam out. The registry is currently in preview. Each sentence needs a correction.

> Draft: "The MCP Registry stops spam with a single ownership check."

The registry uses several mechanisms, not one. Namespace authentication, in which publishers verify that they own the namespace in their server's name, is the first. Character limits and validation form the second, and manual takedown is the third. The summary should name all three.

> Draft: "Once verified, a publisher can put text of any length or form in the free-form fields."

This is wrong. Free-form fields are subject to strict character limits and to regex (regular expression) validation. Both exist to prevent abuse, and they are a separate mechanism from namespace authentication.

> Draft: "The registry detects spam with AI and acts on community reports."

This sentence presents possible future work as current behavior. AI-based spam detection and community reporting capabilities are under consideration, along with stricter rate limiting. They do not belong in a list of the mechanisms that the registry uses now. What exists today for removing entries is manual: the maintainers can take down spam or malicious servers, with the details given in the Moderation Policy.

> Suggested text: "The MCP Registry prevents spam through namespace authentication, character limits and regex validation on free-form fields, and manual takedown by maintainers. Stricter rate limiting, AI-based spam detection and community reporting are under consideration for the future."